Amara is the Primary Owner of her architecture firm's Claude Enterprise organization. The firm hosts a server that approves or rejects each prompt, and she has decided that during a server outage she would rather have staff wait than have prompts go through unexamined.

The control she needs is in the settings for inference hooks, the generally available Enterprise feature that has Claude wait for an allow or deny answer from the organization's server before responding. Under "Failure handling," she sets "Mode" to "Block the request." From then on, a request is blocked whenever the server can't be reached, returns an error, or doesn't answer in time. The change has to be made deliberately, because the default in those three situations is for the request to go ahead without a check.